**Q: When the productivity plugin's memory-management skill keeps a file on a coworker, what's recorded in it?**

A person's profile goes in `memory/people/{name}.md`. The template opens with "also known as" names, role, team and who the person reports to, then continues with Communication, Context and Notes sections. The skill's fictional sample begins like this:

```markdown
# Todd Martinez

**Also known as:** Todd, T
**Role:** Finance Lead
**Team:** Finance
**Reports to:** CFO (Michael Chen)
```

In that sample, Communication notes that he prefers Slack DM and is best reached in the mornings, Context says he handles financial reporting, and Notes mentions that he is a Cubs fan. The skill belongs to Anthropic's anthropics/knowledge-work-plugins repository.